**Shared credentials do not make one harness**

An application might run a support chat for users and an unattended agent loop, both calling Claude with the same API key. For preserved thinking, where edits to earlier turns invalidate later `thinking` blocks, these two are different harnesses. Profiling the breaks, applying fixes and validating them is done once for the interactive path and again for the background loop. Each such separately handled path is called a traffic class.